**If I diff two Claude API stream logs, one with `eager_input_streaming: true` on the tool and one without, what should differ?**

The event types will match. Both logs show `content_block_start`, then a series of `input_json_delta` events carrying fragments of the tool input, then `content_block_stop`. The differences are in timing and fragment size: with the flag, the first fragment arrives immediately and the fragments are longer, because the API no longer buffers each parameter until it is complete.

One change may not be visible in a diff. The validation guarantee is different, so the accumulated input can be invalid JSON, and your handler should validate it before running the tool. On Claude Opus 5.6 and Claude Sonnet 5.6, a tool that also sets `strict: true` is still checked, and its input can arrive all at once at the end.